**Q: I'm new to in-house work and about to try /review-contract from Anthropic's legal plugin. What will it ask me up front, and what happens if I can't answer everything?**

Expect four questions. The review-contract skill in the Legal Productivity Plugin tells Claude to ask which side you are on (vendor/supplier, customer/buyer, licensor, licensee, partner or other) and what your deadline is, since the deadline affects how issues are prioritized. It also asks about focus areas, for example "we need flexibility on term" or "IP ownership is the key issue". The last question covers deal context, such as deal size, strategic importance or an existing relationship.

Gaps do not stop the review. If you give only partial context, the skill has Claude proceed with what it has and note its assumptions.